**Dreaming and `output_behavior` in the Anthropic TypeScript SDK**

`output_behavior` is a setting on dream creation in the Anthropic TypeScript SDK. It selects one of two results: the dream creates a new memory store, or it updates the input store in place. Version 0.117.0 added the setting on 2026-08-13. Dreaming itself had been supported for about a month by then, since version 0.111.0 on 2026-07-10.